**If Anthropic says your customers apply for ZDR directly**

Some companies building on Claude Platform are told by Anthropic that their customers will apply to Anthropic themselves for zero data retention (ZDR). If your company received that instruction, you don't follow the steps for checking end-customer eligibility against Anthropic's criteria on your own. Your route is a separate process, named "Let end customers apply for zero data retention," where "end customers" means the customers you serve.